**Operation and model attributes on `anthropic.model_request`**

On the Claude API's `anthropic.model_request` OpenTelemetry span, `gen_ai.operation.name` has the value `chat`. It is absent when the parent is the API request's span, because that parent carries the attribute in its place. `gen_ai.request.model` names the model that the model request asks for. `gen_ai.response.model` names the model that actually ran it, and this attribute exists only on spans for Messages API requests.